Anthropic can identify violations of its policies with greater precision when a Claude API deployment tells it which user is behind a request. Developers are not required to share this and decide for themselves. Those who opt to do so should apply a cryptographic hash to each user ID before sending it, for the sake of end-user privacy, and then include the hashed value in the Messages API's `metadata` object.